A firmware hobbyist who keeps her project folders tidy wants to know where the setup files for her new pocket computer will land, and what happens if she already has a copy. For her Cardputer-Adv, the `/maker-setup` command of the cwc-makers plugin (in the anthropics/claude-plugins-official repository) settles this in its first step. Claude is told to get https://github.com/moremas/build-with-claude into a directory named `build-with-claude/` under the current working directory. She therefore chooses the location by choosing the folder that she starts from. When `git` is available, the command has Claude use `git clone` to fetch the repo, or `git pull` if the directory already exists. The folder matters for what follows, since the onboarding script in the command's second step is run from inside `build-with-claude/`.